**Procedure: a quarterly access review with the Claude Admin API (Python)**

The review reads three lists and then applies the corrections that the team leads request. It is written for a Claude Console organization.

**Step 1: gather the current state.**

```python
import anthropic

client = anthropic.Anthropic()
ws = "wrkspc_01JwQvzr7rXLA5AGx3HKfFUJ"

for user in client.organization.users.list(limit=10):
    print(f"{user.id}: {user.email} ({user.role})")

for member in client.organization.workspaces.members.list(ws, limit=10):
    print(f"{member.user_id}: {member.workspace_role}")

for invite in client.organization.invites.list(limit=10):
    print(f"{invite.id}: {invite.email} ({invite.status})")
```

The first loop supplies each member's ID, email and organization role. The second shows who can reach the workspace and at what level. The third returns pending, accepted and expired invites together, so group the rows by `status`. An invite carries `id`, `email`, `status` and `expires_at` when `invites.create(email="user@example.com", role="developer")` first returns it.

**Step 2: prepare the shell for changes.** Calls that add or change members send an access token. Put it in `ANTHROPIC_AUTH_TOKEN` and unset `ANTHROPIC_API_KEY`.

**Step 3: fix organization roles.** Take the `user_...` ID from the first loop and pass it with the new role. The response confirms `id` and `role`.

```python
user = client.organization.users.update(
    "user_01WxYzAbCdEfGhJkMnPqRsTu", role="developer"
)
```

**Step 4: grant missing workspace access.** For a member who belongs in the workspace but did not appear in the second loop, call `add` with the workspace ID as the first argument. Check `user_id` and `workspace_role` on the returned member.

```python
member = client.organization.workspaces.members.add(
    ws,
    user_id="user_01WxYzAbCdEfGhJkMnPqRsTu",
    workspace_role="workspace_developer",
)
```